The OAuth app behind a recruiting assistant was re-registered and now has a new client ID. The assistant runs on Claude Managed Agents (beta header `managed-agents-2026-04-01`), where each recruiter's tokens are credentials stored in a vault. Its developer finds that `client_id` is locked after creation, as are `mcp_server_url`, `secret_name` and `token_endpoint`. She worries that the old entry will keep occupying the server's address.

The route is to archive the old credential and create a new one. Archiving uses `POST /v1/vaults/{id}/credentials/{cred_id}/archive`. It purges the secret, but the credential key, meaning the `mcp_server_url` or `secret_name` that identifies the credential, stays visible on the archived entry. That key is also freed, so the replacement can be created with the very same `mcp_server_url`. She can still see which server the old entry served, and she has no need to invent a different address.